`null` and `[]` mean different things in the `role_ids` field of a Claude Enterprise group, which names the custom roles attached to it. An empty list describes a group that has no roles. A `null` value appears when role data was temporarily unavailable during the Admin API read. A client that receives `null` should retry the request, which separates a degraded read from a group without roles.